vAST (viaNexus Agentic Service Technology), which powers the viaNexus financial data server for AI agents, enforces row-level permissions server-side. Agents automatically discover and query only the datasets that the user's subscription authorizes. viaNexus says this arrangement guarantees institutional-grade license compliance, and it lists the feature under the heading "Granular Entitlements & Compliance."